Anyone who still needs access to Zoom Realtime Media Streams (RTMS) posts a request with their use case in the Zoom Developer Forum. A working setup further requires a server that receives WebSocket streams, a webhook endpoint for RTMS events, and an app with the RTMS feature enabled: a General App for meetings and webinars, a Video SDK App for Video SDK. The Python SDK needs Python 3.10+, while the JavaScript SDK needs Node.js 20.3.0+, with 24 LTS recommended. These requirements come from the zoom-rtms skill in the partner-built Zoom plugin of anthropics/knowledge-work-plugins.